What comes after the baseline score depends on why the Claude app needed an eval. A team whose responses take too long, and which wants quality to hold, continues with `/claude-api latency-optimize`. If the bill is the concern under the same quality condition, the next command is `/claude-api cost-optimize`. A switch to a newer model that is still ahead leads to `/claude-api migrate`, and hill-climbing on the eval leads to `/claude-api hillclimb`. The choice among them is made at the handover of `/claude-api build-eval`, unless one of those workflows was already the caller.